**Can I count on a widget Claude builds for my Android home screen never displaying a password or card number?**

Not completely. When Claude makes a home screen widget in the Claude app for Android, it is told not to show passwords or bank, card or government ID numbers. That instruction isn't a guarantee about everything that appears, because text coming from a connected app (a connector you've linked to Claude) can still show one. If your widget displays text from a connected app, a number or password in that text could end up on your home screen. The feature is in beta on the Pro, Max and Ultra plans.